# Timeline: where Claude fits around a sales call

Anthropic's Claude for sales page describes several tasks that sales teams hand off to Claude. Four of them line up before and after a customer conversation.

**Before the first call.** The seller asks Claude to research the account. Claude looks across the web, filings, news and the team's CRM, its system of customer records. The result is either a one-page brief or a full account plan, written in the team's format, with every fact linked to its source.

**Each morning.** A scheduled Claude task reads the seller's calendar and finds each external meeting. It then sends a brief to Slack that contains attendee bios, the seller's last email threads, open opportunities in HubSpot, recent company news, and three talking points.

**After every call.** The rep runs a command on the Gong or Fireflies transcript:

```
/sales:call-summary
```

It returns the follow-up email and next steps, and fills structured CRM fields for use case, competition, decision process and risks. Sending remains the rep's job: reps review and send, and the record stays current.

**At proposal time.** Claude for PowerPoint builds the proposal in the team's template from three inputs: the Gong transcript, the account brief, and the team's pricing. When the customer has issued an RFP (request for proposal), Claude for Word drafts the response from the team's answer library, with tracked changes for review. The proposal step therefore draws on material from earlier in the sequence, since both the brief and the call transcript feed the deck.